`deploy-preview.yml` is one of five GitHub Actions workflows in Anthropic's archived riv2025-long-horizon-coding-agent-demo repository, built for the AWS re:Invent 2025 demo. The repository's LEARNINGS.md audit marked two of its hardcoded values as must-fix: the top-level `env.AWS_REGION`, set to `us-east-1`, and the stack name passed in the CDK deploy step:

```yaml
--stack-name canopy-app-stack
```

The name `canopy-app-stack` belongs to the Canopy demo project. According to LEARNINGS.md, any project that uses a different CDK stack name will fail to deploy the preview.